Suppose a Python script calls Claude Opus 5.6 through the Messages API and should have that call run only on US-based infrastructure. The prompt and token limit stay as they are, and one more top-level argument joins them:

```python
client = anthropic.Anthropic()

response = client.messages.create(
    model="claude-opus-5-6",
    max_tokens=1024,
    inference_geo="us",
    messages=[
        {"role": "user", "content": "Explain recursion in two sentences."}
    ],
)
for block in response.content:
    if block.type == "text":
        print(block.text)
```

That argument is `inference_geo`, set to `"us"`. Models older than Claude 4.6 reject it with a 400 error.